A craft brewery's inventory tool displays a running feed of what its assistant is doing. Now and then the feed starts partway through, with the first steps absent. The Java code submits the request, does some logging, and only then connects to listen for progress.

That order is the cause. A Claude Managed Agents session (a run started from an agent) reports activity over an SSE (server-sent events) stream, and the stream does not deliver events that occurred before it opened. Anything that happens between the send and the connection is missed on it. The stream-first order closes the gap: open the stream, then send the message. In the Java SDK's beta API:

```java
try (var stream = client.beta().sessions().events().streamStreaming(session.id())) {
    client.beta().sessions().events().send(session.id(), EventSendParams.builder()
        .addEvent(BetaManagedAgentsUserMessageEventParams.builder()
            .addTextContent("Summarize this week's hop stock")
            .build())
        .build());

    for (var event : stream) {
        // handle each event
    }
}
```

Iterating the stream directly requires Java SDK 3.3.0 or later.